**Replacing `unstable_v2_prompt()` for single questions**

A single question to `claude-opus-4-7` can still be asked in the TypeScript Agent SDK after version 0.3.142 removed `unstable_v2_prompt()`. Instead of awaiting one result object, the code loops over messages and picks out the successful result:

```typescript
const q = query({ prompt: "What is 2 + 2?", options: { model: "claude-opus-4-7" } });
for await (const msg of q) {
  if (msg.type === "result" && msg.subtype === "success") console.log(msg.result);
}
```

The function doing this is `query()`, the V1 API exported by `@anthropic-ai/claude-agent-sdk`.